`rbac_groups.create` followed by `rbac_groups.members.add` is the Python SDK sequence for building a populated Claude Enterprise group through the Admin API. The first call returns the new, empty group, and its `id` feeds the second call once per person.

```python
client = anthropic.Anthropic()

group = client.beta.organization.rbac_groups.create(name="Engineering")
client.beta.organization.rbac_groups.members.add(
    group.id, user_id="user_01AbCdEfGhIjKlMnOpQrSt"
)
```

Each call requires an Enterprise Admin API key with `write:rbac_groups`. The add returns 404 for a user who is not yet a member of one of the enterprise's organizations.